The **Access** picker on the **Microsoft 365** card of the Claude for Government Config page controls which Microsoft Graph delegated permissions Claude Desktop requests when a member signs in to the Microsoft 365 connector. A delegated permission lets the application act on a member's behalf, limited to what that member can already do. At least one permission must be selected. Each selected permission must also be added and approved on the app registration in Microsoft Entra.